You stopped a subagent, and now the agent that delegated to it seems stuck. In Claude Managed Agents (beta), the primary thread's agent may still be waiting for the child's end-of-turn report, which never comes once the child has been interrupted. Something else has to reach it before it takes another turn, such as a `user.message` or a report from a different thread. Plan for this whenever you send `user.interrupt` to a child thread.